# Troubleshooting 400 and 404 responses on Plugins API reads

This entry covers `GET` requests to the Plugins API for Claude Enterprise organizations, such as `GET /v1/organizations/plugins`. The `organization_id` query parameter names a linked organization, meaning another Claude organization under the same parent organization as the key.

## The request returns 400

Check the Compliance API first. A key with `read:compliance_org_data` gets its plugin read access only while the Compliance API is on. When it is off, and the key carries neither `read:plugins` nor `read:org_audit`, the `GET` fails with `400`.

Next, look at the format of `organization_id`. The parameter takes the organization UUID displayed in claude.ai's settings, or the same ID in its `org_`-prefixed form. A value that is neither produces `400`.

## The request returns 404

When the request names an organization, there are three possible causes:

1. That organization is not under the key's parent.
2. The Plugins API is not available to that organization.
3. The key cannot read linked organizations, and it named an organization other than its own.

A further cause applies to a key that has no organization of its own. While the Compliance API is off, such a key receives `404` on every request, where the `read:compliance_org_data` case above would have produced `400`.

## The data belongs to an unexpected organization

See whether `organization_id` was left off. In its absence, the read targets the organization in which the key was created. A key with no organization of its own has no such default and must send `organization_id` every time.

The parameter works on any `GET` endpoint of the Plugins API. Writes do not accept it.